Editing the system prompt partway through a conversation, and then returning the model's thinking blocks, produces a 400 error on Claude Fable 5.2. Altering the `tools` list or rewriting an earlier message has the same result under that condition. The mechanism responsible is called the prefix check, and Claude Fable 5.2 applies it to each request, covering `system`, `tools` and prior messages.